The tunnel client limit is one of four conditions for changing a Claude Enterprise MCP tunnel on Docker Compose with no gap. That method starts a second Compose project, with its own tunnel client, while the first is still running, and the tunnel must be below the limit to use it. A related check comes mid-procedure: the new project's `tunnel-client` log must have no `at capacity` line before you go further. When the tunnel isn't below the limit, deploy the change with a gap.